The developer of a real estate listing tool wants a form to fill in live while Claude drafts it: a headline, a price note, then a long property description. She needs to know how the text will reach the browser so she can design the loading state.

JSON outputs on the Claude API fit here. She sets a schema in `output_config.format`, Claude answers with JSON that follows it, and she streams the response. The stream delivers one key and its value at a time, so a short field such as the headline shows up as a unit. A long string usually switches to word-by-word delivery once its first 200 bytes have passed.

That pattern has exceptions. Lists of strings or numbers, strings with `enum`, `const`, `format`, or `pattern`, and long strings on Amazon Bedrock or Claude Models on Google Cloud (Google managed) can arrive all at once.